# How to work with events in the Zoom Calendar API

These steps use the event operations listed in the Calendar reference of the partner-built Zoom plugin (anthropics/knowledge-work-plugins). In the paths, `{calId}` identifies a calendar and `{eventId}` identifies an event.

**1. Confirm the scopes first.** According to the reference, scope names are set operation by operation and are frequently granular. Look up each operation's page on the Zoom API Hub for its exact scopes before writing the implementation.

**2. Add an event.** Three POST operations put an event on a calendar:

```
POST /calendars/{calId}/events            Insertevent
POST /calendars/{calId}/events/import     Importevent
POST /calendars/{calId}/events/quickAdd   Quickaddevent
```

`Insertevent` inserts a new event, `Importevent` imports one, and `Quickaddevent` quick-adds one.

**3. Read events.** Send GET to `/calendars/{calId}/events` (`Listevent`) to list the events on the calendar. Send GET to `/calendars/{calId}/events/{eventId}` (`Getevent`) to fetch a single one.

**4. See the occurrences of a recurring event.** A GET to `/calendars/{calId}/events/{eventId}/instances` (`Instanceevent`) lists all of its instances.

**5. Change an event.** Use PATCH on `/calendars/{calId}/events/{eventId}` (`Patchevent`) to update it. To transfer the event from one calendar to another specified calendar, send POST to `/calendars/{calId}/events/{eventId}/move` (`Moveevent`).

**6. Remove an event.** A DELETE on `/calendars/{calId}/events/{eventId}` (`Deleteevent`) deletes an existing event from the calendar.